**Organization prerequisites for CMEK on Claude Platform**

CMEK (customer-managed encryption key) setup with the Admin API depends on three organization-level conditions on Claude Platform. CMEK itself must be turned on for the organization. The Compliance API must be on as well. Finally, Anthropic must have approved the organization for Access Transparency. All three need to be in place before the first call, which creates the external key.